JetBrains keeps three leaderboards for the AI models it evaluates: best quality, best cost per task, and fastest model. Speaking to Anthropic in August 2026, JetBrains CTO Vladislav Tankov said Claude Fable 5 is more expensive per token, yet its cost per task is lower in some cases. He singled out more complicated, long-running work as where this particularly holds.